# Credential matrix for storage, telemetry and Google Cloud requests in the Claude Admin API

Certain Admin API requests in a Claude Console organization are sensitive actions because they can change access, weaken protections or move data. Out of the box, every kind of API key is barred from them: Console Admin API keys, personal keys and service account keys. An admin can lift that bar with **Allow API keys to perform sensitive actions**, accepting that a stranger holding a leaked key gets the same reach. The table covers three kinds of request where the type of key still matters after the bar is lifted.

| Request | Access token | Organization-scoped personal or service account key | Console Admin API key |
| --- | --- | --- | --- |
| Set a workspace's External Storage or human review (`inference_data_privacy`) | Yes | Only with the exception on | Never |
| Add, change or delete an OpenTelemetry destination, or change its workspaces | Yes | Only with the exception on | Never |
| `data_controls` for Claude Models on Google Cloud (Google managed) | Yes | Only with the exception on | Never |

Read the columns from left to right as an order of preference. The access token comes first, and it normally carries the `org:admin` scope. The user profile request, `POST /v1/user_profiles/{user_profile_id}/providers/google/data_controls`, differs: its token needs `user:developer` or `workspace:developer`.

The middle column is the fallback for a tool that accepts only an API key. Both conditions in it apply together, so a personal key with the exception off is blocked like any other key.

The last column doesn't change with the toggle, because a Console Admin API key belongs to neither a user nor a service account.